Setup is done, and a new 1L is staring at an empty prompt with no idea what to ask for. The cold-start-interview skill of the law-student plugin, in Anthropic's claude-for-legal repository, plans for that moment. Once the practice profile is written and before closing, Claude is told to offer: "Want to see what I can help with?" If the student says yes, Claude shows a tailored list of concrete things the plugin does best, each paired with a command to try, such as `/law-student:case-brief` or `/law-student:flashcards`. The skill says this one offer solves two problems: the user doesn't know what to do first, and doesn't know what the plugin can do. It asks that the list be specific, not a generic template. The step is skipped if the user already named a concrete first task during the interview.